**I installed a Claude Code plugin for one project only. Must I uninstall it before making it available elsewhere?**

You don't have to. The refusal `Plugin '<name>@<marketplace>' is already installed globally` comes up for plugins already installed at user scope or by managed settings, because those are available in every project. An install that exists only at project scope or local scope doesn't set off that message. Claude Code allows a user-scope install alongside it, and the user-scope install is what makes the plugin available in your other projects. Run the install again and target user scope:

```text
/plugin install <name>@<marketplace>
```